**Q: A coworker says that any app that runs Claude on our dime needs our API key. I'm uneasy about giving that out. And if I sign in to Claude instead, does the app see my password?**

Sharing a key is how some apps have worked, but it isn't the only way. With linked billing, a beta feature for Claude Console organizations that some apps support, you approve a connection between your organization and the app. The app never receives your organization's API key, and it never receives your Claude password either. Anthropic bills your organization directly for the Claude usage in that app. Only a user with the Admin or Billing role can approve the connection.